Batch actions are a feature of `computer_toolset_20260801`, the generally available version of Anthropic's computer use tool. They let several actions come back together in one turn, and Anthropic's changelog gives a click, a type and a screenshot as its example. The result, as Anthropic describes it, is that an agent makes fewer round trips for the same work.